Three different values can serve as the lowest eval score a faster Claude API application must reach. If no drop in quality was allowed, or the question went unanswered, it is the current score, within the noise. If a drop was allowed and the owner named a number, it is that number. If a drop was allowed with no number, it is the score the eval treats as passing. Whichever applies is the quality bar for changes that can alter answers.